**Q: So when the asset-comps rivals table marks a drug as "ahead", that's purely about development timing and says nothing on efficacy, right?**

Right. In the Main rivals table of the asset-comps skill (Anthropic's anthropics/life-sciences repository), the last column places each drug ahead of, level with or behind the subject asset, the drug being analysed, on stage and stated milestones. It comes from `timeline` in findings.json and uses development timing only, never efficacy or safety.

The earlier columns are stage in the indication (with region) and next milestone; efficacy on the endpoint that matters, with trial and population; safety; and dosing and route. A cell says "Not publicly available" only where findings.json does.